A public link to a Claude chat, offered on Free, Pro, Max, and Ultra plans, should be treated as public. Anyone who has the link can view the chat snapshot without a Claude account and can copy, screenshot, or repost it. The rule for deciding what to share is that contents a user wouldn't post on the open web don't belong behind a public link.